`requestOptions:` is the named argument through which one call in the Anthropic PHP SDK receives its own settings, including its own retry count. In this Claude API request, `maxRetries: 5` applies to the single `create` call, where the SDK's default would be two retries:

```php
use Anthropic\Messages\Model;
use Anthropic\RequestOptions;

$result = $client->messages->create(
    maxTokens: 1024,
    messages: [['role' => 'user', 'content' => 'Hello, Claude']],
    model: Model::CLAUDE_OPUS_5_6,
    requestOptions: RequestOptions::with(maxRetries: 5),
);
```

The two `use` lines import the `Model` and `RequestOptions` classes that the call refers to.